Web fetch token usage on Claude Platform can be estimated from three typical examples. An average webpage of 10 kB uses about 2,500 tokens. A large documentation page of 100 kB uses about 25,000 tokens. A research paper PDF of 500 kB uses about 125,000 tokens. These figures are approximate and describe content that Claude retrieves from a URL with the web fetch tool.